**An uncapped customer during a pending logo review**

An organization linked with no limit while a Linked billing app was live, and then the developer sent a new logo to review. The organization remains uncapped through the review and even after a **Not approved** result; one with a $200 USD limit would keep that too. Going live doesn't reset anything either: a $25 USD limit chosen in testing continues until the customer raises or removes it, which becomes possible once the app is live. The setting in each case is the customer's spend cap in the Claude Platform OAuth beta.